Screening an invention disclosure for initial patentability, checking open source compliance, reviewing an intellectual property clause, and tracking registrations and renewal deadlines are all handled by one plugin in the Claude marketplace. The same plugin takes a first pass at trademark clearance, triages freedom-to-operate questions, and drafts or triages cease-and-desist letters and DMCA takedowns, whether the user is sending one or responding to one. That plugin is IP Legal, found at claude.com/marketplace/plugins/ip-legal.